**Q: New to MCP Tasks. The server gave me a `taskId`. Now what do I do to get my answer?**

Poll for it. In MCP Tasks, the Model Context Protocol extension for long-running operations, the client calls `tasks/get` and passes the `taskId`. Every response reports the task's current status. While the status is `working`, the operation is still running, so you wait and call `tasks/get` again, respecting the `pollIntervalMs` value.

Keep going until the task reaches a terminal state, meaning `completed`, `failed` or `cancelled`. For terminal states, the `tasks/get` response also carries the final result or the error, so the same method that reports progress delivers the outcome.